**`stop_sequences` and `output_config.format` act on text, not thinking**

`stop_sequences` and `output_config.format` both shape a Claude API response, and neither reaches into thinking. A stop sequence is matched only outside thinking, so Claude can write one while it thinks and the response carries on. `output_config.format` works with thinking turned on: the text block holds nothing but the JSON, and thinking is where Claude works out the answer.